Chopping every reply after a fixed number of characters was the quick fix at a car-maintenance Q&A site. The team added it when answers grew after an upgrade from an earlier Opus model to Claude Opus 5, and now explanations of brake noises end mid-sentence.

The growth is expected: by default, Claude Opus 5's user-facing responses run longer than those of prior Opus models. The way to control response length is to prompt for it explicitly, and the instruction need not be elaborate, since a short conciseness instruction is effective. The team can drop the cutoff and add a line such as this to the system prompt:

```text
Answer concisely and put most of the reply into the main answer.
```

Lowering the effort parameter is no substitute, because on Claude Opus 5 it governs how much the model thinks and does not reliably shorten the visible reply.